`putAdditionalHeader()` and the other `putAdditional` builder methods in the Anthropic Java SDK set undocumented parameters on Claude API requests, and they carry a security warning. Whatever is passed to one of them can take the place of a value that the client itself sets, a header being one example. There is a second effect when the same name has already been set on the builder: the SDK can send both values. For these reasons the methods are meant for trusted input data and nothing else.